Service organizations, information security, EU data privacy, US healthcare data and payment card data are the focus areas of five compliance frameworks: in the same order, SOC 2, ISO 27001, GDPR, HIPAA and PCI DSS. These five are the common frameworks listed by `compliance-tracking`, a skill in the Operations plugin from Anthropic's anthropics/knowledge-work-plugins repository.